Same-day feature access in the typical case, AWS Marketplace billing and operation by Anthropic come together in one alternative to Claude on Amazon Bedrock. A team that runs on Bedrock today and wants that combination does not have to plan the move unaided, because a migration guide exists for current Bedrock users. The offering is named Claude Platform on AWS.